**Claude for M365 on-device storage**

Claude for M365, the family of Claude add-ins for Office, keeps four kinds of data on each user's own device: chat history, uploaded skills, connector registrations, and sign-in credentials. They live in the browser storage of the webview, the embedded browser that Office provides to display the add-in. Being stored locally does not mean the data always stays there, since some of it still leaves the device while the add-in is in use.